**Editing the Endpoint URL clears header values**

**Endpoint URL** is the Claude Enterprise Inference hooks setting that names where verdict requests go. Changing it clears every stored value under **Custom request headers**, the static headers an AI security server uses to authenticate the caller. The purpose is to make sure your credentials are never sent to a new destination. Re-enter the values once the URL has been changed.